**The Artifact tool in plugin evals**

The Artifact tool is turned off in runs of `claude plugin eval`, the Claude Code command (v2.1.269 or later) that scores a plugin against test cases. For a skill that publishes an artifact, graders, the pass/fail checks on what Claude produced, can assess only what the skill produces before the publishing step. Write such cases around that earlier output.